The "Changes" part of a Claude API preserved-thinking migration report holds the fixes for edits that invalidate earlier `thinking` blocks on models such as Claude Fable 5.1. It contains one diff per cause, numbered in the order of application. Each diff has one of three tags: *applied and measured*, *proposed*, or *needs an eval*. The entries also give the break share, meaning the share of conversations whose reasoning was invalidated, before and after the change.